Running a handful of Linux servers for a community radio station, Dele uses Claude Code to edit scripts and wants a check in place before any write touches system folders or the file holding the station's keys.

The Security Validation pattern fits this. It appears in the hook patterns reference of plugin-dev, a plugin in Anthropic's anthropics/claude-plugins-official repository, and it blocks dangerous file writes with a prompt-based hook, one whose logic is written as instructions. The hook sits on the `PreToolUse` event with the matcher `Write|Edit`:

```json
{
  "PreToolUse": [
    {
      "matcher": "Write|Edit",
      "hooks": [
        {
          "type": "prompt",
          "prompt": "File path: $TOOL_INPUT.file_path. Verify: 1) Not in /etc or system directories 2) Not .env or credentials 3) Path doesn't contain '..' traversal. Return 'approve' or 'deny'."
        }
      ]
    }
  ]
}
```

The prompt passes in the target path through `$TOOL_INPUT.file_path`, lists three checks (system directories, `.env` or credentials, `..` traversal) and asks for 'approve' or 'deny'. Its stated use is preventing writes to sensitive files or system directories.